**`mcp-client-2026-11-21` and tool images**

Of the three MCP connector beta headers (`mcp-client-2025-11-20`, `mcp-client-2026-09-15`, `mcp-client-2026-11-21`), only `mcp-client-2026-11-21` delivers images from tools on remote Model Context Protocol (MCP) servers. With it, Claude receives each image and the Messages API response includes it, apart from certain images that the API leaves out. Send it as the request's only `mcp-client` header. Connect only servers you trust: an image reaches Claude before your code can inspect it and can contain text meant to steer Claude.